**Limits on a script that supplies MCP request headers**

A script that generates request headers for an MCP server in Claude Desktop on 3P must finish within 30 seconds, work without asking the user for input, and manage without `CLAUDE_HELPER_CONTEXT`. In other respects it runs the way an `inferenceCredentialHelper` does. Only servers that come from managed configuration can use it. When the server's entry uses `oauth`, the script's output leaves the `Authorization` header as it is. These limits describe the headers helper, which an administrator configures through the `headersHelper` key in `managedMcpServers`.